A call center manager asks for one screen that shows every waiting line in Zoom Phone, its performance numbers and its recorded calls. Her developer counts three API calls and wants to know how many permissions they add up to.

By the granular OAuth scopes reference in the partner-built Zoom plugin for Claude, the answer is two. List call queues and List call queue analytics share a scope, and Get call queue recordings has its own:

```
phone:read:list_call_queues:admin
phone:read:list_call_queues:master

phone:read:list_call_queue_recordings:admin
phone:read:list_call_queue_recordings:master
```

The first pair is listed for both the queue list and the analytics, so no separate analytics scope appears in the Call Queues table. The second pair is listed for recordings only. The developer picks the `:admin` or `:master` form from each pair.